**Design note: git in a long-running Claude Opus 4.6 agent**

*Role of git.* The agent uses git for state tracking. Git contributes two things to a multi-session task: a log of completed work and checkpoints that can be restored. Claude's latest models, a group that covers Claude 4.6 and later, perform especially well at using git to track state from one session to the next.

*Working rhythm.* The prompt explicitly asks Claude to track its progress and concentrate on incremental work. It also says that the task is very long and may benefit from a clear plan. Claude is encouraged to spend its entire output context on the task and to continue systematically until done, on the condition that it does not run out of context while holding significant uncommitted work.

*Git operations that need confirmation.* Anthropic's sample prompt for Claude Opus 4.6 sorts actions that warrant asking the user into three groups, and git activity appears in each:

- **Destructive:** deleting branches, alongside deleting files, dropping database tables and `rm -rf`.
- **Hard to reverse:** `git push --force`, `git reset --hard` and amending published commits.
- **Visible to others:** pushing code, alongside commenting on PRs or issues, sending messages and modifying shared infrastructure.

*Obstacles.* The same sample tells Claude that destructive actions are not a shortcut when something gets in the way. Its two examples are bypassing safety checks with `--no-verify` and discarding unfamiliar files, which may be in-progress work. This agent's prompt includes both the category list and the obstacle rule.